`error.details.error_code` is the response-body field where the Claude API's Update Workspace endpoint reports its specific errors, alongside the general HTTP errors that any method can return. Among the HTTP 400 codes are `access_transparency_required`, `external_key_validation_failed`, `external_key_validation_timed_out`, `key_profile_mismatch`, `user_profile_not_found` and `workspace_policy_violation`. The code `sandbox_egress_restricted` comes with HTTP 403, and `external_key_changed` comes with HTTP 409.